**The `browser_state` block (Claude Messages API)**

A `browser_state` block, placed in `tool_result` content, describes the caller's browser after a browser toolset member call. It gives the full inventory of open tabs, marks the active tab, and can list side effects (tabs opened, download state changes) in the optional `state_changes`. Each `tool_result` may contain at most one, and only when it is a non-error result answering a browser toolset member `tool_use`.

```json
{
  "type": "browser_state",
  "tabs": [{"tab_id": "tab-2", "title": "Docs", "url": "https://example.com", "active": true}],
  "state_changes": [{"type": "tab_opened", "tab_id": "tab-2"}]
}
```